Administrators who block Claude Code plugin marketplaces by host or by path depend on `hostPattern` and `pathPattern` entries being applied. Correct enforcement of those entries arrived as a security fix in Claude Code 2.1.119, released on April 23, 2026. The managed setting that holds such entries, and that the fix corrected, was `blockedMarketplaces`.